Several pages of a long laptop session are already in a bike-sharing startup's database, saved newest first, when the next page is refused as too large. The session now has to be read again from its beginning, and the developer plans to hash message text to avoid storing anything twice.

No hashing is needed. When the Claude Compliance API endpoint `GET /v1/compliance/apps/sessions/local/{session_id}/messages` returns `transcript_page_read_limit_exceeded` on an `order=desc` read, the recovery is an oldest-first walk without `page`. A message has the same `id` in both directions, so `id` is the deduplication key. In Python:

```python
def keep_new(messages, seen_ids):
    for message in messages:
        if message["id"] not in seen_ids:
            seen_ids.add(message["id"])
            yield message
```

The developer fills `seen_ids` from the rows already saved, sets the request timeout to at least 5 minutes, and follows `next_page` until it is `null`.